To keep its database tidy, a veterinary triage chat filters each model reply before storing it, keeping the block types it can display and discarding the rest. The chat uses the Claude API advisor tool (beta `advisor-tool-2026-03-01`), through which the main model consults a second model, and those consultations are among the discarded blocks.

That filter must not shape the history sent to the API. In a multi-turn conversation, the full `response.content` goes back into `messages` on the next turn, including every `advisor_tool_result` block, which is the block that carries the advice. In Python:

```python
messages.append({"role": "assistant", "content": response.content})
```

This holds even for blocks that the app cannot read. An advisor such as Claude Opus 5.6 returns `advisor_redacted_result` content with an `encrypted_content` field, which can only be replayed. Filter for display, and send the history whole.